`middleware: [first, second]` is how both the TypeScript SDK and the Ruby SDK from Anthropic register two middleware when a client is created. Middleware is developer code that intercepts requests and responses. Although the registration syntax is shared, the call that forwards a request to the next handler differs. A TypeScript middleware calls `next(request)`. A Ruby middleware calls `call_next.call(request)`. In either language, the middleware returns the response from that call or a replacement for it.